**Avoiding batch-after-batch delegation**

When a Claude Managed Agents (beta) coordinator hands 200 records to its roster of listed agents, it cannot have them all in progress together, because a session holds only 25 child threads at once. The work proceeds in batches. To skip that, enable dynamic workflows on the `multiagent_20261001` type (not accepted on Amazon Bedrock) and let the agent start a workflow run, whose agents get through every record in phases without batching. Budget the session, since each of those agents consumes tokens.